An invoice-matching agent logs a message that sends its developer to the office IT desk, where nobody can explain it:

```text
Access restricted by network policy. Contact IT Administrator.
```

The text came with a 403 error on a Messages API call. The call was made by a script in the agent's cloud sandbox, using a key from the company's second Claude organization.

This response comes from the Claude API restrictions in Claude Managed Agents (beta). From a cloud sandbox with `limited` networking, a restricted call returns a 400, 403, or 404 error, and a Messages API call with another organization's key gets the 403 and message shown above. The key can be valid and `api.anthropic.com` can be an allowed host, and the error still appears. The developer fixes it by moving the Messages API call out of the sandbox.